# Troubleshooting: `claude --cloud` prints "Not uploading this working tree:"

**Applies to:** Claude Code on macOS, Linux, and WSL, when `claude --cloud` tries to bundle your local repository and upload it for a cloud session.

**Symptom:** No session starts. The error contains `Not uploading this working tree:`, names the cause, and says what to change. The upload needs git 2.31 or later and a checkout layout that it supports.

| Cause | Fix |
| :- | :- |
| Installed git is older than 2.31 | Update git, then retry |
| You started inside a submodule | Start from the main checkout of a clone made with plain `git clone` |
| The clone was made with `git clone --separate-git-dir`, `--shared`, or `--reference` | Same as above |
| The checkout has `core.worktree` set, or the repository keeps refs in the reftable format | Same as above |
| A linked worktree has sparse-checkout settings in its own `config.worktree` file, written by `git sparse-checkout`, or Claude Code created it with `worktree.sparsePaths` | Start from the repository's main checkout |
| Your git configuration includes a file inside the checkout, such as an `include.path` entry pointing into the repository | Move the file outside the working tree or remove the include, then retry |

**A related refusal:** On the same platforms, Claude Code also declines the upload when it can't follow a git setting that affects which attribute rules apply to your files. One example is `core.attributesFile` set in an included config file. The refusal message names the setting and the fix.

**Skipping the upload entirely:** If the repository is on GitHub, none of these requirements has to be met. Push your branch, install the Claude GitHub App on the repository, and run `claude --cloud` again. The session then clones from GitHub.